It is Fatima's first week as a frontend developer, and she starts a task on claude.ai/code against a repository on her company's GitHub Enterprise Server (GHES) instance. The work halts with the message "Authentication failed while accessing the repository".

She was running a Claude Code cloud session, which clones the repository from GHES and pushes changes back to a branch. This error can mean that she has not connected her own GitHub Enterprise account to Claude, a step separate from the instance connection that an Owner makes for the organization.

The fix has two parts. First, Fatima opens the repository picker on claude.ai/code and connects her GitHub Enterprise account from there. Then she starts a new session rather than continuing the stopped one. Cloud sessions on GHES are available to organizations on Team and Enterprise plans.